Twenty-four hours is how long a workflow run in Claude Managed Agents (beta) may last by default. Time might keep counting while the run is paused, for example at the session's budget, so a pause is no guarantee of extra time. Your application has no way to set this lifetime; only the agent that starts the dynamic workflow can choose a shorter one. Once a run goes past its lifetime, it ends with `result.error.type: "timeout_error"`.